**Q: Do I have to wait for the first result before my TypeScript Agent SDK app can show a fast mode badge? I'd like it on screen before anyone types.**

You don't have to wait. `fast_mode_state` (`"on"`, `"off"` or `"cooldown"`) and `fast_mode_disabled_reason` (the code for the check that blocked fast mode) are not limited to `SDKResultMessage`. The same two fields are also on `SDKSystemMessage` and on `SDKControlInitializeResponse`, which lets you read the fast mode state ahead of the first turn.

When you build the badge, handle the reason code `pending`, which means the availability check hasn't completed yet. The reason field requires Claude Code v2.1.219 or later.